# Worked example: bootstrap configuration with Entra ID

An IT team runs Claude Desktop on 3P and wants each user to receive settings from a central server, signing in through Entra ID. The team uses these keys, shown with placeholder values:

```json
{
  "bootstrapEnabled": true,
  "bootstrapUrl": "https://config.example.com/claude",
  "bootstrapOidc": {
    "clientId": "<client-id>",
    "authorizationUrl": "https://login.example.com/authorize",
    "tokenUrl": "https://login.example.com/token",
    "scopes": "<scope-a> <scope-b>",
    "additionalRedirectReferrerHosts": "sso.example.com"
  }
}
```

All three keys need version 1.10628.0 or later and must sit in a device management (MDM) profile or the local configuration file. The Admin Console does not offer them, and the app ignores them in a bootstrap response. In an MDM profile, `bootstrapOidc` would be written as one JSON string.

At launch the app fetches `bootstrapUrl`, an HTTPS endpoint whose per-user JSON overlay overrides local settings and makes those values read-only. `bootstrapEnabled` is already `true` by default. Switching it off would skip the fetch and keep the URL.

The required `clientId` identifies the desktop app registration, a public client using PKCE. This team gives `authorizationUrl` plus `tokenUrl`, the alternative to an HTTPS `issuer` with OIDC discovery. It picks space-separated `scopes` and makes sure that the token's audience matches what the bootstrap server validates.

`redirectPort` is absent because Entra ID accepts any loopback port, so the app uses a free one each time. A provider needing an exact match, such as Okta, would require a fixed port and a registered `http://127.0.0.1:<port>/callback` (or `http://localhost:<port>/callback` with `redirectHost` set to `localhost`, only if the registered redirect URI specifies it).

During testing the callback was rejected over its referrer, and the app log named `sso.example.com`. Adding it to `additionalRedirectReferrerHosts`, which takes space-separated hostnames, makes it accepted alongside the authorization URL's host.